Claude Managed Agents (beta) is not eligible for zero data retention (ZDR), with a single exception: self-hosted Managed Agents under Legacy ZDR. Sessions are stateful resources, and their transcripts remain until you delete them. The product is also not eligible for HIPAA, a status that applies to all Managed Agents sub-features. The endpoints concerned are `/v1/agents`, `/v1/sessions` and `/v1/environments`.